The Vanta connector, a plugin in the Claude marketplace for working with a trust management program in Vanta, lists several tools for the answer library, the knowledge base and tags. They include `addAnswerLibraryTags`, `addPendingAnswerLibraryQuestionAnswers`, `approvePendingAnswerLibraryQuestionAnswers`, `addKnowledgeBaseResource`, `addKnowledgeBaseTags`, `addTagsToCategory` and `createTagCategories`. Whether a given tool is available depends on the connected organization's enabled features and the user's permissions.